**Session runtime and scripts left open by a stop**

Session runtime in Claude Managed Agents (beta) can outlast the agent's turn when async tools are enabled. Under that setting, the agent writes short scripts that make its tool calls, and those scripts can stay open after a model refusal or an error stops the agent. Runtime accrues for as long as the open scripts work. A pause by the server is no guarantee of relief either: runtime can also accrue while the server has paused the scripts.